**Zilliz plugin**

The Zilliz plugin is a plugin for managing Zilliz Cloud. It is made by Zilliz, the same name that the cloud service carries, and it appears as a listing in the Claude plugin marketplace on claude.com, at https://claude.com/marketplace/plugins/zilliz. Its listing calls it a "Zilliz Cloud management plugin" and credits it with the line "Made by Zilliz".